**Q: The box I deploy from has no `jq`. How can bash get a freshly created agent's ID out of `ant`?**

Anthropic's `ant` CLI does the extraction itself. `--transform id` is a GJSON path that selects the `id` field of the response, and `-r` (long form `--raw-output`) prints a string result without quotes, following jq's semantics. Command substitution then captures the bare ID:

```sh
AGENT_ID=$(ant beta:agents create --name "My Agent" --model '{id: claude-sonnet-5-6}' \
  --transform id -r)

ant beta:agents retrieve --agent-id "$AGENT_ID"
```

Without `-r`, the string prints with its quote marks, and they would end up inside the variable. The same `--transform id -r` pair works on other `ant` create commands; agents sit under `beta:` because they are a beta resource of the Claude API.